**Showing readable role labels beside each group**

A dashboard row such as "Engineering: Compliance Reviewer" combines two Claude Compliance API responses. Role names and descriptions live on role records, so fetch List Compliance Roles and index the results by `id`, for example `rbac_role_01N2pQrS8tUvWxYz5AbCdEfGh`. Next fetch List Compliance Groups and look up every role ID a group carries in that index to get its `name` and `description`. A group's assigned role IDs are found in its `roles` array.